**An empty tag map is not proof of an untagged session**

A remote session that has tags can still come back from the Compliance API's List remote sessions endpoint with no tags shown. Being in a project empties the map, and so does the case where the session's tags aren't served. Storage under a customer-managed key can have the same effect, as can an organization whose data is kept for a limited time. The field affected is `tags`, a map from tag key text to tag value text for tags on the session itself, returned by `GET /v1/compliance/apps/sessions/remote`.